While testing a viewer for past Claude conversations, a front-end developer named Marit notices a blank piece inside one user's message. She suspects that her parser dropped some words and starts hunting for a bug.

Her data comes from the remote session transcripts of the Claude Compliance API, fetched with `GET /v1/compliance/apps/sessions/remote/{claude_remote_session_id}/messages`, and the blank can be intentional. Claude's apps add some notes for the assistant to a user's message without showing them to the user, and the API withholds some of these notes. A withheld note comes back as an empty `text` block marked with this flag:

```
added_as_context: true
```

An empty `text` block carrying that flag is a withheld note, so Marit's viewer can label it as such instead of reporting an error. The withholding doesn't cover everything the apps add: other added text is returned in full.